**The `memory` frontmatter field for Claude Code agents**

`memory` is a frontmatter field for agents that Claude Code began supporting in version 2.1.33 on February 6, 2026. It enables persistent memory for the agent. Three scopes are available: `user`, `project` and `local`. An agent given project scope has this line in its frontmatter:

```yaml
memory: project
```